A JSON body whose `type` is `"connector_request_block"` describes a block that keeps an organization's members from requesting one directory connector. Beside `type` it shows `created_at`, a timestamp, and `directory_connector`, an object with `id`, `description`, `directory_url`, `name`, `url` and its own `type` of `"directory_connector"`. That shape is the example 200 response of Get Connector Request Block in the Claude API. The endpoint is part of the Connectors API, a beta for Claude Enterprise organizations that excludes Claude Platform (Claude Console) organizations and those with HIPAA readiness enabled.